**Type glossary for the Claude Files API in the Anthropic C# SDK**

A C# program that uploads a file and cites it in a message needs `using` directives for `Anthropic`, `Anthropic.Core`, `Anthropic.Models.Files` and `Anthropic.Models.Messages`. It starts from `AnthropicClient client = new();`. The entries below assume `client.Files` with no beta header, on SDK 12.41.0 or later.

**`FileUploadParams`.** The argument to `client.Files.Upload`. Its `File` property carries the content to store.

**`BinaryContent`.** The type of that `File` property. Implicit conversions accept a `byte[]` or a `Stream`. To name the file and state its content type, construct one by hand:

```csharp
new BinaryContent
{
    Stream = File.OpenRead("doc.pdf"),
    FileName = "doc.pdf",
    ContentType = new("application/pdf"),
}
```

**`FileMetadata`.** The result of an upload. `ID` identifies the stored file. `ExpiresAt` gives the time when the file expires and holds `null` if no expiry exists. That `null` behavior belongs to calls without a beta header; a request sending `files-api-2025-04-14` gets the field back only for files that have an expiry.

**`FileDocumentSource`.** A reference to an already uploaded file, placed in the `Source` of a `DocumentBlockParam` in a Messages request. Given a `FileMetadata` named `meta`, the block is:

```csharp
new DocumentBlockParam { Source = new FileDocumentSource { FileID = meta.ID } }
```

Note the two names: the property is `ID` on the metadata and `FileID` on the source.

**`HttpResponse`.** The return value of `client.Files.Download`, which accepts a file ID as a string, for instance `"file_011CNha8iCJcU1wXNR6q4V8w"`. The response is not the content itself. `ReadAsString()` yields the content as text, and `ReadAsStream()` yields it as a stream.